# Briefing: who and what can steer a Claude Security scan in GitHub Actions

Text in a pull request can steer a scan by the Claude Security plugin's GitHub Action, and several of the action's inputs carry warnings about trust. These are the points for a reviewer of the workflow file.

**Apps and bots.** `allowed_bots` is a comma-separated list of the apps and bots whose events may start a scan. It has no entries by default, and the job fails for any app not listed. Anyone whose text can make a listed app push can steer a scan, so the list should hold only trusted apps and never `*`.

**Drafts and external branches.** Both `scan_drafts`, which has draft pull requests scanned, and `dangerously_scan_external_branches`, which lets the job go on for an external branch, default to `false`.

**Model selection.** The value of `model` should be built only from text chosen by people with write access. It is an alias or a full name for a model that supports auto mode, and the action ignores `ANTHROPIC_MODEL` in `env:`. On a cloud provider, an alias works only when `default_opus_model` or `default_sonnet_model` supplies its full name.

**Variables and commands.** `scan_variables` names more job variables for the scan, such as `NODE_ENV`, and must not name a secret. An allow rule in `claude_args`, such as `--allowedTools "Bash(npm test:*)"`, is the remedy when auto mode's classifier denies a test command.

**Gateway host.** Where `model_base_url` points at a model gateway, the organization should control the host name's DNS, since the action's relay reaches every IPv4 address of that name, private ones included. The gateway key travels only as a bearer token.